**Session files under a chosen folder name**

Claude Code normally files sessions under a folder derived from the working directory, such as `-Users-me-proj` for `/Users/me/proj`. On Python Agent SDK v0.2.140 or later, or TypeScript Agent SDK v0.3.234 or later, the files can sit under an explicitly supplied name in `projects/` instead. This applies when two variables are set together: `CLAUDE_CONFIG_DIR`, which places storage in `$CLAUDE_CONFIG_DIR/projects/`, and `CLAUDE_CODE_PROJECT_DIR_NAME`, which supplies the folder name.